**How do I know I've reached the last page when listing with the Compliance API?**

For most endpoints, check `has_more`. The cursor scheme (`after_id`/`before_id`) and the page-token scheme (`page`) both return it, and you stop once it is `false`. The session endpoints, local and remote, are the exception. Their responses include `next_page` and omit `has_more`, so the stop condition there is `next_page` being `null`. In practice, a loop over activities, chats, users, or groups watches `has_more`, while a loop over local or remote sessions keeps sending `next_page` back as `page` until it comes back `null`.